**Q: My understanding is that "Undisclosed" on an S&P Global M&A tear sheet should mean the data tools had no number for that deal. Correct?**

A: Yes. The Investment Banking / M&A reference of S&P Global's tear-sheet skill, in the anthropics/financial-services repository, reserves "Undisclosed" for transactions where the tools genuinely return no value. It states a hard rule: "If the M&A tools return a transaction value, it must appear in the output." Downgrading a known deal value to "Undisclosed" is labeled a data integrity violation. The reference also notes that deal values are expected in the M&A Activity part of the sheet and that bankers notice when they are missing.